**Controlling how often Claude checks in**

To decide when Claude stops for permission before acting, for example before it uses one of your connectors, open the mode selector in the chat box; you can switch whenever you like. Anyone looking for the older "Ask before acting" label will find it as "Manually approve" (Manual), and "Act without asking" is now "Skip all approvals" (Skip). Along with "Automatically approve" (Auto), these make up the three modes of Claude Cowork.